**How much is actually paid on a Claude API invoice**

The sum that gets charged to a payment method for a Claude API invoice isn't always the invoice total. Any applied balance, meaning a balance already on the account and used automatically, is subtracted from the total first. What remains is the figure to be charged, or to be paid by organizations that use bank transfer, and the invoice labels it "Amount due."